Once a Claude API Message Batch has been archived, its results are unavailable, and the beta `BetaMessageBatch` object records when this took place in `archived_at`. A separate question is whether cancellation of the batch was ever started. If it was, the starting time appears in another field, which otherwise has no value: `cancel_initiated_at`. Both fields use RFC 3339 datetime strings and can be null.